**How to find a notebook in the Building Effective Agents Cookbook**

The Building Effective Agents Cookbook presents its detailed examples as Jupyter notebooks. These steps lead to the right file.

1. Open the anthropics/claude-cookbooks repository on GitHub and go to patterns/agents. That directory is the reference implementation for Erik Schluntz and Barry Zhang's blog post "Building Effective Agents" (anthropic.com/research/building-effective-agents), and it holds minimal example versions of the common agent workflows that the post discusses.

2. For the workflow notebooks, look for three files. `basic_workflows.ipynb` is titled Basic Workflows, `evaluator_optimizer.ipynb` is titled Evaluator-Optimizer Workflow, and `orchestrator_workers.ipynb` is titled Orchestrator-Workers Workflow.

3. When the topic is several agents, check the two notebooks whose titles mention multi-agent work. Async Multi-Agent Orchestration is in `async_multi_agent_orchestration.ipynb`. Multi-Agent Teams Under Latency Pressure and Budgets is in `latency_multi_agent.ipynb`.

4. To reach "Build a Self-Improving Harness from Human Feedback," step into a subfolder. Its path relative to patterns/agents is `self_improving_harness/self_improving_harness.ipynb`.

The six notebooks linked under Getting Started in the README have these paths, relative to patterns/agents:

```
basic_workflows.ipynb
evaluator_optimizer.ipynb
orchestrator_workers.ipynb
async_multi_agent_orchestration.ipynb
latency_multi_agent.ipynb
self_improving_harness/self_improving_harness.ipynb
```

Only the last of these links points into its own folder; the other five name files directly in the directory.